Both Anthropic and Google have to switch on a project before it can serve end customers with retained prompts and responses stored in the platform's own bucket, and the order is Anthropic first. On Claude Models on Google Cloud (Google managed), the platform handles Anthropic's part itself in the Verification Portal (Programs > Enterprise Frontier Safeguards > Google Cloud projects) and asks its account team if the project isn't shown. For Google's part, the request goes through the Anthropic account team. These two steps start enrolling the project that calls Claude in Enterprise Frontier Safeguards (EFS), a beta feature.